**A colleague told me the Salesloft integration for Claude has five search tools. Did she count right, and which are they?**

She did. Of the 14 tools on the Salesloft listing in the Claude marketplace, five have names starting with `search_`: `search_accounts`, `search_conversations`, `search_opportunities`, `search_people` and `search_users`. People and users are treated separately, each with a search tool of its own. Every one of the five also has a counterpart whose name ends in `_by_id`, which gives `account_by_id`, `conversation_by_id`, `opportunity_by_id`, `person_by_id` and `user_by_id`. No search tool is listed for teams; the only team-related tool is `current_team`.